**`seats: 1` in Claude Approvals guarantees a second pair of eyes, right?**

It doesn't. In a Claude Approvals policy (`.claude/approvals.yml`), the `seats` field sets how many people a rule asks for, and with `seats: 1` the author can meet the requirement alone.

`seats: 0` goes further: the pull request can merge without any human review, whether a person or a bot wrote it.

If what you want is approval from a person other than the authors, add a policy rule that excludes authors. For the **Claude Approvals** check to block a merge, it also has to be a required check in GitHub with the policy enforced. Approvals is in public beta on Team and Enterprise plans.